Shell commands normally work on a Windows network drive that was mapped and reachable before the sandbox VM of Claude Desktop on third-party (3P) started. One kind of attached network folder never gains shell access, however early it was mapped: a folder located below a DFS link. The agent can still use its file tools in such a folder, while a script or build has to run against local copies of the files.